An engineer maintaining an internal code-review bot tries to add safeguards to the workspace the bot has always used. In the Claude Console, the card he wants can't be selected. His organization has an older agreement with Anthropic, and the workspace is on **Legacy ZDR**.

That is expected behavior for Enterprise Frontier Safeguards (EFS), in beta, on Claude Models on Google Cloud (Anthropic managed). ZDR stands for Zero Data Retention. The Claude Console doesn't let anyone select the **Enterprise Frontier Safeguards** card for an existing workspace on **Legacy ZDR**.

An organization with a Legacy ZDR arrangement uses a new workspace for EFS instead. The engineer creates one and selects the **Enterprise Frontier Safeguards** card during creation. He then sends the bot's traffic to that workspace, where EFS applies to every request to every model.